A procurement analyst at an insurance carrier is drawing up a shortlist of outside firms that could build an automated assistant for claims staff. She wants vendors used to working where rules are strict and customers are very large. One name she meets is Tribe AI. Anthropic's customer case study on the company lists it as a software startup located in North America. According to that case study, Tribe builds AI products and agents for some of the world's largest companies, and it does so in regulated industries such as financial services, healthcare, legal and insurance. Insurance is named outright, so the firm matches her sector. She records Tribe AI on the list as a North American startup, noting that the description comes from Anthropic's case study.